A customer complains about one particular phone conversation, and Aisha, a support engineer, wants to pull up that single record. She holds an identifier but is unsure which request accepts it.

The Zoom Phone API has four GET endpoints for individual call records, and each takes a differently named identifier. The Phone reference in the partner-built Zoom plugin (Anthropic's knowledge-work-plugins repository) lists them with these operation IDs:

```
GET /phone/call_history/{callHistoryUuid}        getCallPath
GET /phone/call_history_detail/{callHistoryId}   getCallHistoryDetail
GET /phone/call_logs/{callLogId}                 getCallLogDetails
GET /phone/call_element/{callElementId}          getCallElement
```

Aisha matches her identifier to the path parameter. A `callHistoryUuid` goes to "Get call history", whose operation ID is `getCallPath`, a name that does not echo the path. A `callHistoryId` gets call history detail, a `callLogId` gets call log details, and a `callElementId` gets a call element. The base URL is `https://api.zoom.us/v2`.